Nadia consults for three clients, each with its own Claude organization, and she builds a report comparing their limits family by family. Her script joins rows on the readable label, such as `Claude Sonnet 4.x`.

That join is fragile. In the response of the Claude API endpoint `GET /v1/organizations/rate_limits`, a model group's `group.display_name` is a human-readable name meant for display only, and it may change.

The dependable key is `group.id`, an opaque identifier such as `rlg_01VPTCmyiu5ZLsWkcxYG2pY8`. For a model group it is the same in every organization and never changes, which suits a comparison across clients. Nadia should join on `group.id` and print `group.display_name` as the row heading. The entry's own top-level `id` would not work for this join, because it differs per organization.